**Q: Just checking before I send this deck up: under the ib-check-deck guidance, I should spell out "don't" and "won't" and drop the exclamation point on my title slide, right?**

Right on both counts. The IB Terminology Reference, part of the ib-check-deck skill in the pitch-agent plugin of Anthropic's GitHub repository anthropics/financial-services, lists contractions among the language patterns to avoid in investment banking (IB) materials. Its examples are "don't" becoming "do not" and "won't" becoming "will not". Exclamation points appear on the same list, described as "Generally inappropriate for IB materials".